# Troubleshooting: a message disappears after a `UserPromptSubmit` hook runs

**Applies to:** TypeScript Agent SDK applications whose `UserPromptSubmit` hook can block or stop messages.

**Symptom:** You sent a message with a `uuid`, and either no Claude Code result lists it in `user_message_uuids` (v0.3.259 or later), or a result arrived with `num_turns: 0`.

Check when the hook acted and what it returned.

**No result ever lists the message.** The message was sent while another turn was running, and the hook's output at pickup was a block alone. Claude Code drops such a message. It doesn't reach Claude, isn't saved for a later turn, has no result of its own, and is absent from every result's list. The fix is a timeout on waiting for a result that lists a message sent during a running turn.

**A result comes later, and Claude knows the text.** The message was stopped, not dropped. For a message picked up mid-turn, this happens when the hook output sets `continue: false`, even alongside `decision: "block"`, or when a prompt hook answers `ok: false` without `continueOnBlock: true`. A stopped message waits for its own turn and gets a result. Its text remains in the conversation, so Claude sees it on the next turn.

**The result is a success with zero turns.** The message started its own turn, and the hook blocked it or stopped it with `continue: false`. The result has `is_error: false` and `num_turns: 0`, and echoes the message's `uuid` as other results do. Code that looks for `terminal_reason` finds no such field here; the block message or stop message is in `result`.